**What the wildcard warning in Claude Code does and doesn't change**

The "has a wildcard before the rest of the command" warning is informational. Claude Code raises it for a `Bash` allow rule such as `Bash(git * main)` so that you can narrow a wildcard that turned out broader than you intended. It doesn't drop or rewrite the rule: Claude Code keeps it, and matching works exactly as before. The broad rule goes on approving commands, inserted options included, until you edit it.